A secondhand marketplace rewrites its posting rules every few months as new kinds of sellers arrive. Each time, the developer who owns the trained classifier has to relabel old listings and train again, so enforcement trails the written rules.

Moderation policies that are likely to evolve are a sign that Claude fits better than traditional machine learning (ML). Once an ML approach is established, changing it is laborious and data-intensive. Claude can adapt to changed or added moderation policies without extensive relabeling of training data.

With Claude, the marketplace's moderation needs are defined in a prompt, and the unsafe categories can be customized. If the categories live in a Python list named `unsafe_categories`, a new rule against minors posting becomes a new entry:

```python
unsafe_categories = [
    "Hate",
    "Non-Violent Crimes",
    "Underage Posting",
]
```

Sample listings that should and should not be flagged give the developer material for testing the revised policy.